An ended connection to the customer's Claude organization, an account with no credit that can pay, an exhausted monthly spend limit on the customer's organization, and a spend cap that the customer set for the app and has now reached all lead to the same outcome. Anthropic can't bill the customer, so the Claude API refuses the customer-paid request. A developer investigating a Linked billing (beta) refusal will usually find one of these behind it.